A wind farm operator keeps self-hosted Claude Managed Agents on Docker Compose. An agent there reviews turbine maintenance logs with dynamic workflows, a beta feature in which the agent writes a script that starts many agents and combines their results. Runs now regularly come close to 128 agents at once, and the developer has been hunting for a resource block to edit, because a friend who uses Kubernetes mentioned one.

On Docker Compose, the answer is to size the host. The friend's block belongs to Kubernetes deployments, where `requests.cpu` and `limits.memory` are set under `server.resources` in the server values file.

The target is the same on both platforms. With the default `scheduler.max_concurrent_turns`, each server runs up to 128 workflow agents at once. When runs often approach that number, give each server 4 vCPUs and 8 GiB of memory, plus 1 GiB if it uses the Files API.